**Retiring a service account you no longer use**

*Our old deploy pipeline is gone, but its service account still sits in our Claude Console organization. How do I get rid of it from a Python cleanup script? The script uses our Admin API key today.*

Archive the account through the Admin API:

```python
client.beta.organization.service_accounts.archive(service_account.id)
```

Your script needs a different credential for this step. Like the other service account endpoints, this one accepts only an OAuth token with the `org:admin` scope and rejects an Admin API key. Log in with `ant auth login --profile admin --scope org:admin`, then construct the SDK client (`anthropic>=1.1.0`) with `profile="admin"`. If the same script created the account only seconds earlier, the call can briefly return 404, so catch `anthropic.NotFoundError` and retry.